Suppose a company holds two arrangements with Anthropic at once: Legacy Zero Data Retention and a Business Associate Agreement (BAA). Declaring its existing organization free of protected health information (PHI) is the step to avoid, whether through the account team or in the Verification Portal. A new organization is the right place for that company to adopt Enterprise Frontier Safeguards (EFS), the beta offering for Claude's most capable models.